**Candidates, intersections and follow-up work**

A quality company trading at a value price due to a temporary headwind illustrates an intersection, the kind of overlap where the best ideas often arise. A stock that passes a screen, though, is only a candidate and not a conclusion, and whatever the screen returns still requires fundamental work. Both points are notes from Anthropic's idea-generation skill, found in the anthropics/financial-services repository on GitHub.